**Q: I assumed the profitability page in the earnings-analysis template stops at operating margin and sticks to adjusted numbers. Is that so?**

It goes further on both counts. The one-page Profitability Analysis in the earnings-analysis skill's report template (anthropics/financial-services) covers gross margin drivers and trends and operating margin, and then moves to below-the-line items such as interest and tax. It also includes an EPS reconciliation of adjusted versus GAAP. The Margin Analysis table on that page lists gross, operating and net margin across four quarters, with the year-over-year change in basis points. Under the table, a Key Drivers list marks positive drivers with + and negative drivers with -.